**What `N/M cases` tells the reader**

On a hand-built eval or hillclimb page in the `claude-api` skill's workflow, `N/M cases` marks a round that has not finished running. It belongs to a small set of defaults for pages beyond the builder's `report.html`. The page is regenerated in place whenever a step or round completes, so no new file appears per step, and long content starts out collapsed. Like the other defaults for these pages, they can be adapted to the user's data and wishes.